Suppose a platform resells Claude access to a company and wants a request attributed to that company. If the company has a user profile in the Claude API, the platform can take the profile's `id` and send it with the request. This works for three kinds of request: Messages, Message Batches and token counting. The header that carries the profile `id` is `anthropic-user-profile-id`.